# Design note: checkpoints in a team's Claude Code workflow

This note places checks at four points in a change, using wording from the Claude Code prompt library. Paths and numbers are placeholders.

**While editing broadly.** A codebase-wide prompt should ask for the affected locations to be found before the edits happen. For a migration from an old logging API to a structured logger, the wording is `identify every place that needs to change, then make the changes`. For text replacements, we ask to see each occurrence in context and add `leave tests and the changelog alone`.

**While testing.** We choose among three prompts. Existing code gets `write tests for app/parsers/feed.py, run them, and fix any failures`. New behavior gets the test-first form, `write tests for the password reset flow first, then implement it until they pass`. Thin coverage gets `read coverage/coverage-summary.json and add tests for the lowest-covered files until each is above 80%`.

**Before committing or applying.** Local edits are checked with:

```
review my uncommitted changes and flag anything that looks risky before I commit
```

Infrastructure changes are checked by pasting the Terraform plan output into the prompt first and then sending:

```
here is my Terraform plan output. what is this going to do, and is anything here going to cause problems?
```

**At the pull request.** The reviewer sends `review PR #247 and summarize what changed, then list any concerns`.

**Setup this depends on.** The pull request review needs GitHub access, which means either an authenticated gh CLI or GitHub added as a claude.ai connector. That same setup also enables working an issue from start to finish with `read issue #312, implement the fix, and run the tests`.